**My verdict store generates a random UUID per incoming call. A colleague says that's wrong for Inference hooks. Why?**

A locally generated ID can't tell that two attempts belong to one delivery. Inference hooks, offered only to Claude Enterprise organizations, have Anthropic call your AI security server for an allow or deny verdict. If the connection attempt fails, Anthropic retries once, 100ms later, with the same `webhook-id` header and the same signature.

Key your verdict records on `webhook-id`. The value is unique for each delivery, so separate requests never collide, while a retried request maps to the same key as the original attempt. The body's `request_id` holds the identical value if that is easier to reach. Keep the `reference_id` you returned in the record too, for matching denials in the Activity Feed.